One retry rule covers every conflict error in an insurance broker's upload script for its claims-intake plugin. Some conflicts clear within moments, while one has been looping all morning. The Claude Enterprise Plugins API returns two kinds of `409` from `POST /v1/organizations/plugins/{plugin_id}/versions`, and `error_code` tells them apart.

| `409` variant | Meaning | Response |
| --- | --- | --- |
| No `error_code` | Another upload to the plugin, or a change of its served version, has not finished. | Try again shortly. |
| `skill_name_taken` | The plugin is in the library marketplace, and the version adds a skill with the same name as an organization skill. | Rename the skill, or remove the organization skill in claude.ai. |

The script should retry only the first kind. For `skill_name_taken` it should stop and alert someone, since the name clash has to be resolved first.